Anthropic's Zapia case study explains the market problem that led BrainLogic to launch its AI assistant. It states that over 70% of consumer transactions in Latin America involve WhatsApp, where buyers message sellers directly to ask questions and negotiate purchases. The practice is convenient, but it creates inefficiencies because businesses struggle to keep up with high message volumes. Zapia was launched to streamline these message-based commerce interactions.